**Is the admin tool something I install separately?**

*I've unpacked the release archive for a self-hosted Claude Managed Agents server and want to add workers of my own. A colleague mentioned an admin tool. Where do I get it, or can I skip it and use the Claude Console?*

You already have it. The admin CLI is called `cma-server-admin`, and it is at the top of the release archive, so change into that directory and run it as `./cma-server-admin`.

The Claude Console isn't the place for this job. Workers, the processes that run an agent's built-in tools such as `bash`, need an environment and an environment key. For workers that you run yourself, the CLI's `bootstrap` subcommand creates both and prints the settings that a worker starts from.